The system-role entry in a Claude API `messages` list, known as a mid-conversation system message, restricts what can come after it. There are two valid cases. In one, nothing follows, because the entry is the last item of `messages`. In the other, the next item is an `assistant` turn. A user message directly after it satisfies neither case. The rule applies on the models that support `{"role": "system", ...}` inside `messages`; models that do not support it respond with a 400 error.